**Q: Which commercial and plant-setup documents does the Claude for Manufacturing onboarding skill request?**

Under quoting and commercial, the intake list in the `onboarding` skill names four items: a recent quote you sent a customer, your supplier RFQ package if you have a standard one, your standard supplier quality clauses and commercial terms, and a trade study or design memo if you have done one. Under plant setup it also names four: a shift calendar or shift pattern, a part master / routing export, machine classes, setup times or cutting data if you keep them, and an approved supplier list. The part master / routing line carries a skip tag when NetSuite is connected.